**Q: What will this line from our deploy script print? `ant beta:agents list --transform '{id,name,model}' --format jsonl`**

It prints your agents as JSON Lines, meaning one JSON object per line, and each object contains only three fields: `id`, `name` and `model`.

Each part of the command to Anthropic's `ant` CLI has a job. `beta:agents list` calls the Claude API's list endpoint for agents, a beta resource for which `ant` sends the `anthropic-beta` header itself. `--transform '{id,name,model}'` is a GJSON path that runs on every agent in turn and keeps those fields. `--format jsonl` selects the line-per-item output, which is the format for reading lists in scripts. The list auto-paginates, and `--max-items N` caps the total number of results.